Shoppers on a grocery-delivery app can upgrade their plan mid-chat, which unlocks partner integrations that the app only discovers at that moment. The developer deploys Claude on more than one platform and needs to add such a tool without invalidating preserved thinking, the earlier reasoning that a change to `tools` can break.

The route depends on which beta header the platform takes.

Where `inline-tools-2026-09-15` is available, append a system message containing a `tool_addition` block, and define the new tool inside it.

On a platform without that header, add the tool to the end of the `tools` array with `defer_loading: true`. That addition isn't a change, because a deferred tool stays out of the prefix check until something refers to it. Then offer the tool by name in a `tool_addition` block of a system message, sending the beta header `mid-conversation-tool-changes-2026-07-01`.